**Setting a Claude Tag Bundle's instructions from Go**

To set the instructions of a Claude Tag Bundle with anthropic-sdk-go, the operation is Update Bundle, which arrived on 2026-11-16 in release 2.10.0; from that release, Bundle also returned `instructions`. Six days earlier, on 2026-11-10, release 2.9.0 had given Claude Tag Slack channel settings a `reply_mode` and put Claude Tag metrics into the analytics summaries and users reports. The Claude Tag endpoints, which are for Claude Enterprise organizations, first appeared on 2026-10-23 in Anthropic Go SDK 2.3.0.